A supervising attorney at a law school clinic reviews student work before it goes out, and she wants setup questions that reflect that arrangement. The litigation-legal plugin's `/cold-start-interview` skill, in the anthropics/claude-for-legal repository, adjusts its escalation questions by practice setting in three ways.

Legal aid and clinic users, like her, are routed toward a supervision model: supervising attorney of record, sign-off chain and review-queue mechanics. Midsize-firm, large-firm, in-house and government users are asked for the full escalation chain, the authority ladder and an internal-contacts table. Solo and small-firm users without a hierarchy get the authority-ladder questions reframed as "when do you call in outside counsel or a colleague for a second opinion." For them, escalation maps to consulting someone, not routing a matter for approval.